**Backoff is wrong when the refresh may have succeeded**

Waiting works against you once `auth.claude.com` may have replaced a customer's refresh token, because a repeat is accepted only within 30 seconds of the replacement. Your app can't observe when that happened. It measures from the time it sent the first request and keeps a margin for the second one's travel. The situations that call for this single, instant retry in Linked billing (Claude Platform OAuth beta) are a network drop after sending and any `5xx` other than a `503` refusal, the kind marked by `retry-after` plus `"type": "error"` at the body's top level.